**Inference and conversation history in Claude Desktop on cloud providers**

Claude Desktop, when used through AWS, Google Cloud, or Microsoft Foundry, sends inference through the cloud provider that the organization configures. Inference is the step in which the model processes a request and produces its response. Conversation history is handled separately and is stored locally. Anthropic described both points on June 22, 2026, when it announced that the full desktop app, with chat, Claude Cowork, and Claude Code, was available in beta on those three providers.